Deciding that a role may look up models but may not submit batches needs no special permission language on Claude Platform on AWS. The administrator writes Allow and Deny statements in standard policy syntax, listing API actions and the workspaces they cover. A wildcard workspace resource is written `arn:aws:aws-external-anthropic:*:*:workspace/*`. The system that applies these statements to each principal is AWS IAM.

```json
{
  "Effect": "Allow",
  "Action": ["aws-external-anthropic:GetModel", "aws-external-anthropic:ListModels"],
  "Resource": "arn:aws:aws-external-anthropic:*:*:workspace/*"
}
```